# Anatomy of a Get Per-User Token Usage response

The legacy Claude Enterprise report at `GET /v1/organizations/analytics/user_usage_report` in the Claude API answers a successful call with HTTP 200 and a JSON object. That object has five top-level fields: `data`, `data_refreshed_at`, `has_more`, `next_page` and `organization_id`, whose value looks like `org_013FP9SaFPBg7Kw7fetjn6cF`. The `data` field is an array of usage rows. The excerpt below shows part of one row.

```json
{
  "actor": {
    "deleted": true,
    "email_address": "jane@example.com",
    "name": "Jane Smith",
    "type": "user_actor",
    "user_id": "user_01AbCdEfGhIjKlMnOpQrSt"
  },
  "cache_creation": {
    "ephemeral_1h_input_tokens": 0,
    "ephemeral_5m_input_tokens": 0
  },
  "cache_read_input_tokens": 3200000,
  "output_tokens": 891000,
  "requests": 128,
  "server_tool_use": {
    "web_search_requests": 10
  },
  "total_tokens": 5377000,
  "uncached_input_tokens": 1284500
}
```

**Who.** The `actor` object names the user to whom the row is attributed. Its `type` is always `"user_actor"`. In this example it also holds `user_id`, `name`, `email_address` and the boolean `deleted`.

**How many tokens.** Five fields count tokens. Input appears as `uncached_input_tokens`, `cache_read_input_tokens` (input read from the cache) and `cache_creation` (input for cache creation). Generated tokens appear in `output_tokens`, and `total_tokens` covers all token types. Unlike the others, `cache_creation` is an object, divided here into `ephemeral_1h_input_tokens` and `ephemeral_5m_input_tokens`.

**How much activity.** The `requests` field counts API requests in the row's scope and can be null. For sandbox or code-execution events it counts execution spans, not HTTP requests. Inside `server_tool_use`, `web_search_requests` gives the number of web searches made, which is 10 in this row.